Tractor mechanics query a repair assistant that puts a 200,000-token service manual in front of each question. Its developer wants to know what reusing the manual costs on Claude Fable 5.2 compared with paying full price each time.

Prompt caching bills writing content to the cache separately from reading it back. Claude Fable 5.2 and Claude Mythos 5.2 share these USD rates, where MTok means a million tokens:

| Item | Per MTok | For the manual |
| --- | --- | --- |
| Base input | $8 | $1.60 |
| 5-minute cache write | $10 | $2.00 |
| 1-hour cache write | $16 | $3.20 |
| Cache read | $0.20 | $0.04 |

Cache reads include both hits and refreshes. The read price is 0.025 times base input, the multiplier that Claude Fable 5.1 and Claude Mythos 5.1 also use. Cache read prices differ by model, so the $0.20 figure shouldn't be reused for other models.